Tracking a Zoom meeting's status and head count takes four webhook events in the partner-built Zoom plugin's Node.js example. Joins (`meeting.participant_joined`) add one participant, and departures (`meeting.participant_left`) subtract one with a floor of zero. Status moves to `in_progress` at `meeting.started` and to `ended` at `meeting.ended`. The in-memory entry is looked up by `payload.object.id`, and a 200 response follows the update. The handler doing this is `/webhooks/zoom`.

```js
const id = String(req.body.payload?.object?.id || '');
const state = meetingStore.get(id);
// ...
return res.status(200).send('ok');
```